**Q: Our team uses pnpm, and the target folder already has a few files in it. Will `/new-sdk-app` insist on npm or ignore what's already there?**

Its instructions cover both concerns. The `/new-sdk-app` command, which creates Claude Agent SDK applications as part of the Agent SDK Development Plugin (`agent-sdk-dev`) in `anthropics/claude-plugins-official`, tells Claude to use the user's preferred package manager. It names npm, yarn and pnpm for TypeScript, and pip and poetry for Python, so pnpm is one of the listed choices. Tooling is the fifth requirement question, where Claude confirms the tools with you.

On existing content, the command says Claude should always check whether directories or files already exist before creating them.